# The `/macro-rates` Command in the LSEG Financial Analytics Plugin

The LSEG Financial Analytics Plugin is a partner-built plugin kept in Anthropic's GitHub repository anthropics/financial-services. It packages LSEG's financial analytics MCP tools into eight workflows, and `/macro-rates` is the one that builds a macro and rates dashboard. That dashboard shows key economic indicators, the yield curve with slope analysis, a real rate decomposition and swap spread context. Its inputs come from LSEG's macroeconomic data, yield curve, inflation curve, swap pricing and historical data tools.

The command is written as a workflow of seven steps, with five LSEG tools called in the middle five:

1. Gather input from the user.
2. Pull macro indicators with `qa_macroeconomic`.
3. Get the yield curve with `interest_rate_curve`.
4. Decompose real rates with `inflation_curve`.
5. Analyze swap spreads with `ir_swap`.
6. Add historical yield context with `tscc_historical_pricing_summaries`.
7. Synthesize the dashboard.

For domain knowledge on macro-rates analysis, the command points to a separate skill named macro-rates-monitor.

Step seven assembles six components: a macro summary table, the yield curve with its slope metrics, the real rate decomposition, a swap spread table, historical context, and an overall macro-rates assessment two to three sentences long. Although the assessment comes last in that list, it comes first in the finished dashboard. The command tells Claude to open with the overall macro assessment, then detail each component, and to give every part of the dashboard a clear label.